**How does Adspirer Search Ads split its tools for Google versus Bing? One tool per platform?**

Two per platform. Adspirer Search Ads, a plugin on the Claude marketplace, has a separate read tool and write tool for each ad platform it supports. For Google Ads, the pair is `google_ads_read` and `google_ads_write`. For Microsoft Advertising, the tool names use the platform's other name, Bing Ads, so the pair is `bing_ads_read` and `bing_ads_write`. That makes four platform tools, divided both by platform and by reading versus writing, among the 15 tools on the plugin's listing.